**Design systems and Motion capabilities (Claude Enterprise custom roles)**

Design systems and Motion are two entries in the list of capabilities for custom roles, which Claude Enterprise organizations use to decide which features members can reach. Design systems grants the ability to create and edit design systems. Motion grants the ability to make short motion pieces that play in place and export as video. Like other custom role capabilities, they affect only members whose role is set to "Custom."